# Which request lists external keys on my platform?

List External Keys returns the external key configs in the caller's organization. The path always ends in `/v1/organizations/external_keys` and the method is `GET`, but the host and the credentials depend on where you reach the Claude API. Choose the case that matches your setup.

**You call the Claude API directly.** Use `api.anthropic.com` and pass your API key as a bearer token.

```bash
curl https://api.anthropic.com/v1/organizations/external_keys \
    -H 'anthropic-version: 2026-10-21' \
    -H "Authorization: Bearer $ANTHROPIC_API_KEY"
```

**You use Claude Platform on AWS.** The host includes your AWS region, the request is signed with SigV4 (AWS Signature Version 4), and a header carries the workspace ID.

```bash
curl https://aws-external-anthropic.$AWS_REGION.api.aws/v1/organizations/external_keys \
    -H 'anthropic-version: 2026-10-21' \
    --aws-sigv4 "aws:amz:$AWS_REGION:aws-external-anthropic" \
    --user "$AWS_ACCESS_KEY_ID:$AWS_SECRET_ACCESS_KEY" \
    -H "x-amz-security-token: $AWS_SESSION_TOKEN" \
    -H "anthropic-workspace-id: $ANTHROPIC_AWS_WORKSPACE_ID"
```

**You use Google Cloud (Anthropic managed).** The URL contains your project, and the bearer token is an access token printed by `gcloud`.

```bash
curl https://claude.googleapis.com/v1/projects/$ANTHROPIC_GOOGLE_CLOUD_PROJECT/locations/global/claudeOrganization/invoke/v1/organizations/external_keys \
    -H 'anthropic-version: 2026-10-21' \
    -H "Authorization: Bearer $(gcloud auth application-default print-access-token)"
```

Two of the three requests authenticate with an `Authorization: Bearer` header, though the token differs: an API key in the direct case and a gcloud access token on Google Cloud. The AWS request is the only one that signs with AWS credentials, and the only one that sends `anthropic-workspace-id`.

One header is shared by all three commands. Each sends `anthropic-version: 2026-10-21`. That header is an optional string for this endpoint.